An engineer on a home-renovation advice app changed how a size cap drops old photos, expecting Claude Opus 5.5 to stop losing earlier reasoning. The comparison of request pairs came out identical before and after.

The comparison is the pair diff from the Claude API's preserved-thinking workflow: `prefix_diff.py` lists each edit to history between the two requests where a conversation first broke, since such edits invalidate later `thinking` blocks. A fix that changes nothing there has two possible explanations. It can be a miss, meaning the slice of test conversations never exercised that code path, for instance because none held enough photos to reach the cap. The remedy is to extend the slice, without claiming more than was measured. Otherwise the diagnosis was wrong, and this code path was not what produced the listed edit.